`match.path_patterns` is one of the match fields of a domain entry, a rule in a Claude Tag Bundle that allows or blocks requests. It belongs to the Claude Tag API, which is in beta and available to Claude Enterprise organizations only. Every item in the list is an RE2 regular expression. The text it is compared with is the request's path after decoding, with the query string removed. A pattern therefore sees the decoded path alone and never the query parameters that follow it.